Dolores runs a small bakery and still uses an Android phone that she bought several years ago. Her nephew showed her a shortcut on his own home screen that opens a Claude conversation in one tap, and she wondered whether her older phone could have the same thing.

What her nephew has is the Claude Android widget, and it is available on Android 8.0 Oreo and above. The question for Dolores is therefore which Android version her phone runs. If it is 8.0 Oreo or any later release, she meets the version requirement and can add the widget: touch and hold an empty area of the home screen, tap "Widgets", find and tap "Claude", drag the widget into position and release it. A phone running a version older than Android 8.0 falls below the requirement.